**I'm new to administering Claude Enterprise and I'm building a small bot that approves members' connector requests. What kind of key does it need?**

Give it an Admin API key with the `write:connector_requests` scope. That is the credential accepted by Approve Connector Request, the endpoint `POST /v1/organizations/connector_requests/{directory_connector_id}/approve`, which enables a requested directory connector and approves the members waiting on it. The key that makes the call is recorded as `resolved_by` on the approvals, so the decision is attributed to your bot's key. Along with the key, send the header `anthropic-beta: ce-connectors-2026-09-16` on every request, because the Connectors API is in beta. It is available to Claude Enterprise organizations only, excluding those with HIPAA readiness enabled.